Building a log-triage bot for a hosting company, a Go programmer wants Claude to have a shell plus a custom ticket-lookup tool. Seeing that the tool entry type has a slot for each kind, he fills two slots in one entry.

Those slots are alternatives. The Anthropic Go SDK models a request union, a value that may take one of several forms, as a struct with an `Of`-prefixed field per variant. Only one field can be non-zero, and that field is what gets serialized. Two tools need two `anthropic.ToolUnionParam` entries:

```go
Tools: []anthropic.ToolUnionParam{
	{OfBashTool20250124: &anthropic.ToolBash20250124Param{
		Type: "bash_20250124",
		Name: "bash",
	}},
	{OfTool: &ticketTool},
},
```

Here `ticketTool` is his own `anthropic.ToolParam`. `param.IsOmitted()` checks whether a given variant field is set.